The `model` and `modelOverrides` keys in Claude Code settings both concern model selection but do separate jobs. `model` changes the model that Claude Code starts with. `modelOverrides` maps model IDs to the IDs that your provider uses, with Bedrock ARNs as one example. Either key can go in any settings file: `~/.claude/settings.json` (user), `.claude/settings.json` (project), `.claude/settings.local.json` (local), or managed settings deployed by an organization.